Rosa owns a two-location bakery and pays for ads that appear in people's social feeds. She already works in Claude most mornings and would rather handle that advertising in the same place than switch to a separate tool each time.

The Claude marketplace lists a plugin for this called Meta Ads by OG: Facebook & Instagram Ads. It connects a user's Meta ad account, so that Facebook Ads and Instagram ads can be run from Claude. The plugin's marketplace page has an "Add to Claude" button, which opens in a new tab. Rosa would add the plugin from there and connect the bakery's Meta ad account. Her Facebook and Instagram advertising could then be run from Claude.